**Say I type a plain question about slow checkouts into Grafana's Claude-powered assistant. What actually happens next?**

Anthropic's article on agentic coding walks through almost exactly that case, using the question "What's causing latency spikes in the checkout service?" Claude, which powers Grafana's intelligent assistant for observability data, takes four steps automatically. It identifies the relevant metrics, then constructs appropriate queries in the PromQL and LogQL query languages. It also correlates data across systems, and finally presents actionable insights back to you. Your part is asking the question in natural language, while writing the PromQL and LogQL falls to Claude.